**Q: Someone told me even Anthropic's lawyers built software with Claude Code. Seriously?**

Yes. Anthropic's July 24, 2025 article "How Anthropic teams use Claude Code" reported that the Legal team created prototype "phone tree" systems. Their purpose was to help team members connect with the right lawyer at Anthropic. The article described these systems as prototypes and called the case particularly unique, listing it among the uses that surprised the company. For Anthropic, the example demonstrated how departments could build custom tools without traditional development resources.